**Putting a tested review rule into effect**

Getting Claude Code's `/code-review` command to apply a rule you have finished testing takes one last step, which is merging the rules file into the repository's default branch. Expect possible changes on GitHub as well, since the managed Code Review service that comments on pull requests there takes its rules from the identical file. That file is `REVIEW.md`, and merging it is the final step of the tuning process in `/eval-builder`, a command in public beta.